Claude Opus 4.1 and Claude Opus 4.5 have different lifecycle statuses on Anthropic-operated platforms, a group that includes the Claude API. Opus 4.1 is retired there, and Opus 4.5 is deprecated. Those statuses do not extend to every place where Claude models are served: Amazon Bedrock and Claude Models on Google Cloud (Google managed) set their own retirement schedules.